A support-ticket product might want every client's Claude calls charged to that client's Claude organization. No client can connect yet if the vendor hasn't finished a one-time configuration in the Claude Console. When it's complete, the vendor's OAuth app holds four things: its client ID, a way to authenticate as the app, a service account acting as operator, and a default workspace. A choice about receiving refresh tokens has been made too. This arrangement is called Linked billing, and on the Claude API it has beta status.